**Q: I'm new to all this. What does the project that took first place at the Claude Opus 4.8 Build Day actually do?**

The first-place project was Tekton, a platform that reconstructs historic buildings in 3D. You give it a historical building, and Claude starts by researching that building, pulling together schematics, construction documents, photographs and diagrams. From that material Claude assembles a 3D model, building it up across 339 incremental construction states. Holly Tang and Austin Burgess made Tekton at the hackathon on June 13, 2026. The idea behind it is that when a historic wooden building burns, centuries of craftsmanship can be lost, so Tekton rebuilds such structures digitally and ties each piece to a documented source.